**Zoom WebSocket event format**

Zoom WebSocket events use the same JSON format as Zoom webhook events, according to the `setup-zoom-websockets` skill in the Zoom plugin for Claude. The top level holds `event` (the name), `event_ts` (a timestamp) and `payload`, which contains `account_id` and `object`. The skill's sample is a `meeting.started` event:

```json
{
  "event": "meeting.started",
  "event_ts": 1706123456789,
  "payload": {
    "account_id": "abcD3ojkdbjfg",
    "object": {
      "id": 1234567890,
      "uuid": "abcdefgh-1234-5678-abcd-1234567890ab",
      "host_id": "xyz789",
      "topic": "Team Standup",
      "type": 2,
      "start_time": "2024-01-25T10:00:00Z",
      "timezone": "America/Los_Angeles"
    }
  }
}
```